"The backup model covers every request, including continuations," reads a comment in a patent-summary tool. Then a continuation of a paused summary is refused, and the backup never answers.

The comment is wrong for requests that combine server-side fallback (the `fallbacks` field) with Resumable Messages, which is in beta on the Claude API under the header `resumption-2026-10-08`. A resuming request, one that picks up a paused turn, doesn't fall back. If Claude refuses it, the tool starts the turn again.

One exception is worth coding. When the turn paused at `pause_turn`, a retry on another model might be possible instead. The tool checks `stop_details.resumption.type`. If it is `available_on_other_model`, the tool resends within 5 minutes with the token in `resumption.token`, a model that a fallback credit retry allows, and `fallbacks` left out.